**Q: Do I really have to check PyPI, npm, NuGet and the rest one at a time to learn the current Anthropic SDK versions?**

One request covers them. Anthropic makes the latest versions of the `ant` CLI and its client SDKs available as JSON at a single URL:

```bash
curl https://platform.claude.com/docs/sdk-versions.json
```

The data covers `ant`, Anthropic's command-line tool for the Claude API, and the SDKs for Python, TypeScript, C#, Go, Java, PHP, Ruby, and Rust (beta). Because the format is JSON, a script can read it without scraping each package registry's web page.